Before a release, a QA tester is asked to write test cases for a Zoom app whose main library is moving to a newer version. She needs to know where breakage could appear. The Zoom plugin, a partner-built Claude plugin in anthropics/knowledge-work-plugins, has a Rivet versioning and compatibility reference in its rivet-sdk skill. For upgrades of Rivet (the `@zoom/rivet` package), it names four compatibility risks:

- Module and auth behavior can drift across versions.
- Type aliases or endpoint wrapper signatures can change.
- Event payload shapes can differ for webhook types.
- Receiver behavior can change in Node runtime or Lambda environments.

Each risk gives her a test group: module and auth behavior, calls that rely on types and endpoint wrappers, handling of each webhook type, and the receiver in the environment where the app runs, whether Node or Lambda.